**"Copy settings to…" in Claude Tag admin settings**

"Copy settings to…" is a menu item that Claude Code 2.1.334 (December 1, 2026) added to Slack workspace and channel pages in Claude Tag admin settings. It shares the access bundles attached on that page with other workspaces and channels. The release also removed the remaining answers from the earlier Claude in Slack app in workspaces not connected to Claude Tag, including for Pro and Max accounts; most people there began getting a notice instead.